To view the trace of a Claude Managed Agents (beta) session, build a URL from two values: the workspace and the session ID. An API key in the Default workspace uses the word `default` for the first value, which gives `https://platform.claude.com/workspaces/default/agents/sessions/` plus the ID. For a key outside the Default workspace, your workspace ID goes in that position. Java code can assemble the link right after creating the session.

```java
var workspace = "default"; // your workspace ID if the API key is not in the Default workspace
System.out.println("Trace: https://platform.claude.com/workspaces/" + workspace
    + "/agents/sessions/" + session.id());
```